Suppose a coding assistant built on the Claude API should give its user something to read while a model such as `claude-fable-5-2` reasons about a bug. The application can print a summary of that reasoning piece by piece as it comes in, then print the final answer. What appears is a summary written by another model, not the raw reasoning. With adaptive thinking, where Claude decides per request whether to think, some turns have no thinking to display. Setting `display` to `"omitted"` sends no thinking text ahead of a streamed answer. Anthropic demonstrates the summary-then-answer pattern in its example "Streaming thinking summaries."